On her first afternoon with a new drafting assistant, an insurer's staff attorney sees that every case citation in a memo carries a flag, and a note at the top says the sources were not checked. She wonders what she set up wrong.

Nothing is broken. This is how Anthropic's `litigation-legal` plugin (claude-for-legal repository) behaves with no research tool connected. Its README puts the advice plainly: "Connect a research tool first — the citation guardrails depend on it." Without one, every cite is tagged `[verify]`, and the reviewer note above each deliverable records that sources weren't verified.

The plugin works either way. Connecting a research tool, meaning CourtListener, Trellis, Everlaw or Aurora, lets it do more of the verification for her, since citations retrieved through those connectors are tagged with their source and can be traced back.